`commerce_common/prompt_assembly.py` in the anthropics/commerce-agents repository supplies all three cache breakpoints that the reference shopping and merchant agents place. A breakpoint ends a span of the request that the next call reads back from cache. The first goes on the last tool, the second on the static system text, and the third on the newest persisted message:

```python
with_tool_cache_control(tools)
build_system_blocks(static)
build_request_messages(messages, rolling_breakpoint=...)
```

Nothing per request is placed in `system`.